**Q: I assumed `VertexBackend` covered everything on Google Cloud. Is it also what I use from Java for the Anthropic managed offering?**

It isn't. `VertexBackend` is for Claude Models on Google Cloud (Google managed). For Claude Models on Google Cloud (Anthropic managed), the Anthropic Java SDK has `GoogleCloudBackend`, which is in beta and comes from the `com.anthropic:anthropic-java-google-cloud` dependency. Install that artifact beside `anthropic-java` at the same version.

Create the backend with `GoogleCloudBackend.builder()` or `GoogleCloudBackend.fromEnv()`. The second option reads `ANTHROPIC_GOOGLE_CLOUD_WORKSPACE_ID`, `ANTHROPIC_GOOGLE_CLOUD_PROJECT`, and Google Application Default Credentials. Then hand it to the client builder:

```java
AnthropicClient client = AnthropicOkHttpClient.builder()
    .backend(GoogleCloudBackend.fromEnv())
    .build();
```